**Worked example: correcting a grade 7 worksheet draft**

Suppose a draft grade 7 math worksheet sits on a Design canvas, the set of US-Letter pages that Anthropic's k12-lesson-plan-creation skill (anthropics/k12-teacher-skills) has Claude build for printing. The skill's `claude-artifact.md` guide calls for these corrections.

*The title is white on a navy bar, over a cream background.* Pages are printed in black and white and often photocopied, and white text on a filled bar comes out as a black block. The title becomes dark text, the background becomes plain white (#ffffff), and the print margin is kept. Color can remain wherever nothing depends on it.

*Questions are 12 point, but writing-space labels are smaller.* Body text must be at least 12 point, and each label must match the size of the question it answers, so the labels are enlarged.

*A one-word blank is half an inch long.* Students write in that blank, so it grows to about 2 inches. A phrase would get the rest of the line, and younger students would get longer blanks.

*Handwriting lines run under every task.* Math work needs open space, so the calculation tasks lose their lines. One task asks for a full-sentence written response and follows the regular rule: lines are the default in K–5, but from grade 6 up they appear only if the teacher asks or the content file `lesson.json` marks the answer box `ruled: true`. If kept, the lines are evenly spaced.

At handover, Claude describes in plain words what it made and where, shares the links, notes that printing follows an export to PDF, and invites changes, without discussing tools or formats.